**Our developers run Claude Code through Amazon Bedrock, and skills from their MCP servers never show up. What do I change as the administrator?**

On a cloud provider, MCP skills are off until an administrator enables them. Set `disableDirectMcpSkills` to `false` in managed settings, in the highest-ranked admin source that reaches cloud provider sessions. If that source already has the key set to `false` for Team or Enterprise members, MCP skills turn on for cloud provider sessions as well.

Developers also need Claude Code v2.1.347 or later, a supported model and session type, and a connection to the provider's own endpoint. Review your servers and compliance requirements first. Anthropic doesn't scan these skills, so enable them only if you trust the servers that your developers add.